Identical base prices of $4 per million input tokens and $20 per million output tokens give a developer no way to tell the two latest Opus versions apart. Neither does the 1M-token context window, the 128K synchronous max output, the always-on adaptive thinking, or the effort parameter's Claude API default of `medium`. Within the lineup comparison, only the knowledge cutoff separates them. October 2026 identifies Claude Opus 5.6, the current Opus model, and June 2026 identifies the legacy Claude Opus 5.5.